Someone who asks for one blanket yes or no on AI in their creative practice is asking at the wrong level. The choice is settled mode by mode and task by task, so the answer for one piece of work can differ from the answer for another. This is a key takeaway of the "Putting It All Together" lesson in AI Fluency for Creative Work, a Claude Academy course.